**I've heard the Markifact plugin for Microsoft Ads can change budgets and bids on its own, without asking. Is that right?**

According to Markifact's listing, that is mistaken: the listing for the Microsoft Ads by Markifact plugin states, "Every change waits for your approval." The plugin can handle budgets and bids, but by Markifact's account a change to them is held until you approve it. Markifact describes its Microsoft Ads (Bing Ads) MCP as doing several jobs. It builds Search and Performance Max campaigns, imports from Google Ads, and manages budgets, bids, keywords and negatives. It also runs reports and audits. These capabilities and the approval step are Markifact's own claims in the Claude marketplace.